**After `credential_already_exists` refuses an update: what remains**

A credential update in the Claude Tag API (beta, Claude Enterprise organizations only) can fail with `credential_already_exists`, status `409`, because another credential in the Bundle has the hosts and path prefixes you asked for. The credential you tried to update still has its previous hosts and paths. Should the other credential share your type, one option is to update it with your secret and settings, after reading it in case it holds someone else's secret, which can't be restored. Once that is done, the credential you were originally updating can be deleted.